**Decision Guide: Which Part of Windsor.ai for Finance Fits the Task?**

Windsor.ai for Finance, a Claude plugin made by Windsor.ai, divides its work among several skills and a finance analyst component. The kind of request points to the component that fits.

**Is the goal to measure performance across platforms?** The finance-insights skill fits. It reports, ranks, compares and trends finance performance across Stripe, QuickBooks, PayPal, Xero, Chargebee and Braintree through Windsor.ai, for questions on subjects such as revenue, charges and refunds.

**Is the goal to change a record?** The finance-manage skill makes confirmed changes in Stripe and QuickBooks Online through Windsor.ai. Examples include creating Stripe customers and subscriptions, and creating, importing, updating, recategorizing, voiding and deleting QuickBooks transactions.

**Does the question concern QuickBooks in particular?** The quickbooks skill analyzes and updates QuickBooks Online. It applies when a user asks about QuickBooks income, expenses, profit and loss, invoices, bills, payments, accounts or vendors.

**Does the question concern Stripe in particular?** The stripe skill analyzes Stripe payments and subscriptions, and it creates customers and subscriptions as well. Its topics include Stripe charges, revenue, refunds, fees, payouts, balance and invoices.

**Will the job take several steps?** The plugin includes finance-analyst, described as a finance analyst for Windsor.ai. It is meant for multi-step work across all six platforms, such as reconciling payouts with accounting or explaining a change in revenue.